Roughly 240 questions is the break-even point for building a knowledge wiki, on benchmark figures and in comparison with a larger model searching raw documents without a wiki. The upfront expense being recovered is about $19, the benchmark's average for building the wiki once, although the run captured in the notebook came in at about $16. Both numbers are claims from the README of the knowledge-wiki quickstart in anthropics/claude-quickstarts, whose notebook measures the same costs for whoever runs it.